Amazon Bedrock (bedrock-runtime) nearly matches the Claude API in its support for client-side fallback, the SDK middleware that retries a refused request on the next model you list. The Claude API supports twelve models, and bedrock-runtime has eleven of them, in beta on the Messages API. Claude Mythos 5 is the lone omission; Mythos 5.1 and Mythos 5.2 are both included.